Aisha runs guided meditation classes online and has hired a developer to play her prepared audio into each session from a Linux server, with nobody speaking into a physical microphone.

The developer's tool in the Zoom Video SDK for Linux is `IZoomVideoSDKVirtualAudioMic`, a virtual microphone for audio injection. The API reference in the Zoom plugin (Anthropic's `knowledge-work-plugins` repository) shows it together with the object that sends the audio:

```cpp
class IZoomVideoSDKVirtualAudioMic {
public:
    virtual void onMicInitialize(IZoomVideoSDKAudioSender* sender) = 0;
    virtual void onMicStartSend() = 0;
    virtual void onMicStopSend() = 0;
    virtual void onMicUninitialized() = 0;
};

class IZoomVideoSDKAudioSender {
public:
    virtual ZoomVideoSDKErrors Send(char* data,
                                   unsigned int dataLength,
                                   int sampleRate) = 0;
};
```

`onMicInitialize` hands over an `IZoomVideoSDKAudioSender` pointer. The other three callbacks are `onMicStartSend()`, `onMicStopSend()` and `onMicUninitialized()`. To inject sound, the developer calls `Send` on the sender with the data, its length and the sample rate, then checks the `ZoomVideoSDKErrors` value that it returns.